**Local Testing (plugin-dev, mcp-integration)**

"Local Testing" is a five-step procedure in the tool-usage guide of the mcp-integration skill, part of Anthropic's plugin-dev toolkit for Claude Code. It checks how a plugin uses Model Context Protocol (MCP) tools, in this order:

1. Configure the MCP server in `.mcp.json`.
2. Install the plugin locally in `.claude-plugin/`.
3. Verify that the tools are available with `/mcp`.
4. Test the command that uses the tools.
5. Check the debug output with `claude --debug`.